**Q: I assumed Claude Code only sees a command's output once it finishes. Can it follow a log while we keep talking?**

It can, with the built-in `Monitor` tool. `Monitor` runs a command in the background and feeds each output line back to Claude, so Claude can react mid-conversation. Log entries are one use, and file changes and polled status are others. For your case, a background command that prints new log lines gives Claude each line to respond to while the conversation continues. `Monitor` is not limited to commands: it can also open a WebSocket and treat each incoming message as an event.